**Agentic Research Workflows in Anthropic's FAS: what are they?**

They are pre-configured patterns that ship with Anthropic's Financial Analysis Solution (FAS), a foundation for building AI agents for financial services. The patterns cover three kinds of work: equity research, credit analysis and portfolio optimization. As Anthropic describes them, they combine web search, document analysis and quantitative modeling. Because the Agentic Research Workflows come already configured, a team building, say, a credit analysis agent has an existing pattern to begin from in FAS.